**Questions from Claude Code marketplace maintainers**

The fields below belong to `marketplace.json`, the file that defines a Claude Code plugin marketplace. An entry is one object in its `plugins` array.

*How do users find my plugin in a large catalog?* Give the entry free-form `tags`, which serve search, and a free-form `category` to organize the catalog. `relevance` supplies signals that tell Claude Code when to suggest the plugin. `description` appears in `/plugin` listings and details.

*Why does the UI show `pr-bot` rather than a friendly title?* Neither the entry nor the plugin's `plugin.json` sets `displayName`, so users see the plugin's `name`.

*Where can I store an internal ticket number?* Use the entry's `metadata` object. It is free-form, and Claude Code doesn't read it.

*My plugin is useless unless another one is enabled. How do I say so?* List the other plugin in the entry's `dependencies` array as `"name"`, `"name@marketplace"`, or an object.

*Which field concerns dependencies from a different marketplace?* The top-level `allowCrossMarketplaceDependenciesOn` array names the marketplaces whose plugins may be installed as dependencies.

*How do I record that `pr-bot` became `review-bot` and `stale` is gone?* Add the top-level `renames` map from former names to current names, with `null` for a removed plugin:

```json
"renames": { "pr-bot": "review-bot", "stale": null }
```

*Can one entry send its own HTTP headers?* On Claude Code v2.1.238 or later, an entry's `headers` object is sent when that entry's archive is downloaded. A header there replaces the same-named header from the `headers` of the marketplace source, the object that says where the marketplace file is fetched.